To see which model and which inference geography a cost line belongs to, a Claude Console organization groups its cost report by description, because that grouping adds parsed fields including `model` and `inference_geo`. To see spend per workspace, it groups by workspace. Neither view gets finer than one day, since hourly and minute cost buckets aren't offered and `1d` is the only granularity. These options are `group_by[]=description` and `group_by[]=workspace_id` on `/v1/organizations/cost_report`, the cost endpoint of the legacy Usage and Cost API.